Reporting a Zoom Video SDK problem on the web means supplying the browser, the operating system and any console errors, and stating whether SAB/crossOriginIsolated is configured when that is relevant. Those web details come on top of two general requests, namely SDK logs (covered in `general/references/sdk-logs-troubleshooting.md`) and minimal steps to reproduce the issue. The Zoom plugin for Claude lists all of these in the final step of "Video SDK Triage Intake (What to Ask First)".